**Opening one file can load several others**

A coding bootcamp grades homework with an agent that opens files from each student's zipped submission. The developer wants a switch that stops the agent from picking up instruction files a student might slip in.

In a Claude Managed Agents (beta) cloud environment, reading a file with `read` can also load `CLAUDE.md` and `AGENTS.md` files as instructions. They come from that file's directory and from each parent directory up to the sandbox's working directory. Files they reference with `@` plus a path load too, to a depth of five references. A reference such as `@docs/setup.md` stays nearby, but one can point anywhere in the sandbox, as `@/etc/hosts` does.

The switch does not exist: disabling `read` is the only way to turn this off. Any repository, package or archive an outsider can write, including these submissions, has to be handled as untrusted input.